**Q: Allowed values for status, role and tier in an `/ai-inventory` record? And when is the EU flag true?**

The record format of the `/ai-inventory` skill, part of the ai-governance-legal plugin in anthropics/claude-for-legal, lists these values:

- `status`: `planned | in_development | in_production | deprecated`
- `role`: `provider | deployer | importer | distributor | authorized_rep | product_manufacturer`
- `tier`: `prohibited | high_risk | limited | minimal | gpai | gpai_systemic`

Here `role` is the organization's EU AI Act role for that particular system, and `tier` is the system's risk tier, with `gpai` standing for general-purpose AI. The EU flag is `eu_nexus`. It is true when the system is deployed, offered, or affects people in the EU/EEA.